A worker that dies can leave work items leased to it on a self-hosted Claude Managed Agents queue, and the Python work poller, `client.beta.environments.work.poller()`, picks them up again through `reclaim_older_than_ms`. An orchestrator meant to exit when no work remains, such as one woken by a webhook, gets that behavior from `drain`. Blocking versus non-blocking polling is chosen with `block_ms`, which accepts only 1-999, so 1000 is out of range, and takes `None` for the non-blocking form.